Someone who wants to bring Claude into their own thinking, learning, and everyday tasks can find material gathered for that goal on Claude Academy. The material takes the first conversation with Claude as its starting point, so a person who has never sent Claude a message is within its intended audience. Claude Academy names this collection "Claude for personal use."